One codebase that calls Claude on several clouds can keep a single spelling for each beta, because the name never changes between platforms. Two things still need checking per platform: whether that beta is accepted there at all, and where the request carries it. Microsoft Foundry, Google Cloud, Claude Platform on AWS and the `bedrock-mantle` endpoints of Claude in Amazon Bedrock follow the Claude API's convention, whereas Amazon Bedrock's InvokeModel API expects a body field. That shared convention is the `anthropic-beta` header.

```http
anthropic-beta: compact-2026-09-04
```